A Windows administrator at a hospital supplier added the company's plugin catalog to the registry as user policy, but no plugins appeared in Claude Desktop on 3P. The rest of his Claude configuration had been deployed earlier as machine policy.

Two rules apply to `allowedPluginMarketplaces`, the array that lists an organization's plugin marketplaces. First, on Windows the array belongs in the same registry hive as the rest of the configuration, because the app ignores user policy when machine policy is present. His user-level value was therefore ignored, and he needs to move it next to the machine-level settings.

Second, the array must be encoded as a string. This holds for the Windows registry and also for a macOS profile, so his colleague who manages the Macs follows the same rule. The **Add marketplace** form under **Plugins** in the in-app configuration window validates an entry and exports the encoded JSON.